**Measuring the gaps: a date exercise on Claude Platform releases of 2024**

Counting the days between related releases fixes their order in memory. Each pair below comes from the Claude Platform's history.

**60 days: prompt tooling.** The Developer Console received its prompt generator on May 10, 2024. Automatic test case generation and the output comparison mode followed together on July 9, 2024. For two months the Console could help write a prompt before these two aids for checking one appeared.

**25 days: a model and its longer output.** Claude Sonnet 3.5 became available on June 20, 2024, and that day's release note called it "our most intelligent model yet." On July 15, 2024, a beta header (a request header that switches on a beta feature) allowed the model to generate up to 8,192 tokens of output:

```
anthropic-beta: max-tokens-3-5-sonnet-2024-07-15
```

The date at the end of the header's value matches the date of its release.

**35 days: the period when that header was required.** On August 19, 2024, outputs of 8,192 tokens on Claude Sonnet 3.5 left beta. Requests no longer had to carry `max-tokens-3-5-sonnet-2024-07-15`. A request for such an output needed the header on August 1 and did not need it on September 1.

**76 days: newest model to a deprecation.** Counting again from the arrival of Claude Sonnet 3.5 on June 20, the next stop is September 4, 2024, when Anthropic announced that the Claude 1 models were deprecated.

**63 days: deprecation to retirement.** The September 4 note was an announcement of deprecation. The retirement of the Claude 1 and Instant models was reported separately, on November 6, 2024.